# Design note: authenticating an MCP server for Claude for Microsoft 365

**Context.** The server will be listed under "Managed MCP servers" (Connectors page, Desktop 3P) in the Enterprise Admin Console and used by the Claude add-in for Excel, PowerPoint, Word, and Outlook.

**Eligibility.** The add-in uses the server only if all of these hold: "Transport" is "Streamable HTTP", or "SSE (legacy)" when the server also accepts Streamable HTTP; "URL" and "Headers" contain no double-brace placeholder such as `{{name}}`; "Tool policy" has no rules; "Headers helper script" is empty; and "OAuth" is "None" or "Auto-register (dynamic client registration)".

**Option 1: no sign-in.** With "OAuth" set to "None" and at least one entry under "Headers", the add-in sends those headers and connects directly. A server that needs no sign-in still needs an entry, such as `X-Tenant-ID`.

**Option 2: OAuth per member.** With "Auto-register (dynamic client registration)", or with "None" and no "Headers", each member selects "Connect" in the "Connectors" menu and signs in. The authorization server has to support dynamic client registration.

**Rejected: a fixed key or token.** Under console sign-in, the add-in has no supported way to send one. The console refuses headers that look like credentials, such as `Authorization` or `X-API-Key`, and the headers helper script it proposes instead removes the server from the add-in. A server that needs a credential therefore takes option 2.

**Network requirements.** The server must meet the CORS requirements for connectors, reading `headers` in those requirements as the names under "Headers". With OAuth, the authorization server must meet them too, and both servers must satisfy the OAuth sign-in requirements. These are the things to check when the "Connectors" menu shows "Connection failed" or an error follows "Connect".